**Q: What should the system prompt of a lead agent say in Claude Managed Agents? The roster is configured and workflows are enabled, but my prompt is just "You are a helpful engineer."**

It should cover two things: whom to delegate to, and when to start a dynamic workflow run, the mechanism for work with many pieces. For a `multiagent_20261001` coordinator (beta) with a reviewer and a test agent on its roster, a working example in Python is:

```python
system="You coordinate engineering work. Delegate code review to the reviewer and test writing to the test agent. For a change across many files, start a workflow run that reviews them in parallel."
```

The second sentence routes tasks to roster members, and the third triggers workflow runs. You can also state how many subagents to use at once and what is too small to delegate.